**Working out where a Claude Code cloud session will run**

With nothing but **Default** on the list, all Claude Code cloud sessions land in that cloud environment. Several environments make the answer depend on context. A thread inside a project follows the project's settings. A session you launch yourself from claude.ai/code, the Desktop app, or the mobile app runs in your chosen environment, or in an Owner's organization default when you've made no choice. That current choice is displayed in the environment selector.